Seven platforms and two UI approaches are the options to establish before anything else when a Zoom Video SDK problem arrives with little context. The platform values are `web`, `react-native`, `flutter`, `ios`, `android`, `windows` and `linux`. On the interface side, the choice is between a custom UI that calls the SDK APIs directly and the UI Toolkit (`@zoom/videosdk-zoom-ui-toolkit`). These questions form step one, "Platform + UI Choice", of the triage intake reference in the Zoom plugin for Claude.